To keep spending predictable, a hospital supply company's finance director had set everyone to one smaller Claude model. Then an analyst complained that her forecasting work needed something stronger and she couldn't get it.

This is the tension Anthropic described when it introduced Auto, the model router for Claude Enterprise, in beta on December 14, 2026. People use Claude for jobs ranging from fixing grammar to building a strategic plan, and the right model isn't always obvious. Organizations that control cost by setting a single default model, or by limiting access to frontier models, can end up blocking employees from a more capable model when their work calls for one. Auto is designed to send complex work to a more capable model and keep simple work from using more than it needs. Anthropic says this helps balance cost and intelligence, and staff no longer pick a model for each chat.